Naming the evaluation framework outright, giving the two-axis assessment, and scoring the project on each axis with evidence are the three steps recommended for the Broader Impact section of a grant. In a basic science proposal, for instance, the two axes are how much is learned and how general or fundamental the object of study is. This grant-writing advice comes from the Optimization Function Selection skill in the bio-research plugin of Anthropic's knowledge-work-plugins repository.